The outcome grader in Claude Managed Agents runs without the two web tools, `web_search` and `web_fetch`. It cannot search the web or fetch a URL through them, even when the agents in the session have those tools enabled in `agent_toolset_20260401`. Domain filters such as `allowed_domains` and `blocked_domains` therefore have no web tool to govern on the grader.